`capabilities.server_tools` is a field in the Models API, the part of the Claude API that describes available models. It was added on October 6, 2026, and appears in responses from both the list endpoint and the single-model endpoint:

```
GET /v1/models
GET /v1/models/{model_id}
```

For each model, the field reports whether that model accepts the web search tool and whether it accepts the code execution tool.